A Claude Code plugin cannot read the OAuth tokens issued for its Model Context Protocol (MCP) server, and signing out removes those tokens. While stored, they stay encrypted at rest and are renewed automatically by Claude Code. These four points come from the "Token Storage" part of the authentication reference that ships with the mcp-integration skill in the plugin-dev toolkit.